A training coordinator named Tomás wants to know whether the engineers he supports are retaining what they study about Claude on Vertex AI. He has started drafting his own test questions in a spreadsheet and wonders whether there is something to mark the finish.

The Claude Academy course "Claude with Google Cloud's Vertex AI" already includes checks of this kind. It has 9 quizzes in total. Each of the eight topic modules closes with its own quiz, from the quiz on accessing Claude with the API through the quiz on agents and workflows. The ninth is the final assessment quiz, which is listed at 20 minutes. A completion badge comes after that final quiz.

For scheduling, Tomás can expect one quiz per module and set aside a 20-minute slot at the end for the final assessment.